`dart-build-cli-app` is a skill in the Dart and Flutter plugin for Claude that deals with Dart command-line interface (CLI) applications. It covers five areas: architectural patterns, entrypoint structure, exit codes, stream routing and subprocess spawning. The skill is meant for tasks such as building CLI tools and console utilities in Dart.